**I'm pretty new to this. My team tracks errors in Sentry, and I keep switching windows to read them while I work in Claude Code. Can I just ask about our errors from inside Claude Code?**

You can, with the Sentry plugin for Claude Code. The plugin brings error monitoring and debugging into Claude Code by connecting to your Sentry environment. Once it is connected, you can analyze production errors, investigate stack traces and identify patterns across issues. All three are done through natural language queries, meaning questions written in ordinary words, such as "What are the top errors in the last 24 hours?" The plugin is listed under the name Sentry in the Claude plugin marketplace on claude.com.